**Implementation Guide for HIPAA Entities**

The Implementation Guide for HIPAA Entities, hosted on the Anthropic Trust Center, lists the HIPAA status of every feature in Claude Enterprise and is the authoritative reference for that status. It also contains the detailed implementation requirements and technical specifications. The guide can be downloaded during the HIPAA setup flow. Viewing it requires an access request, and requests from domains that match existing customer accounts are approved automatically.